A `compaction` block, the summary that the Claude Messages API generates under threshold compaction (beta `compact-2026-01-12`), is new content as far as prompt caching is concerned. It has to be written to the cache when compaction occurs. If the request has no additional cache breakpoints, the effect spreads further: a system prompt that was already cached is invalidated too, and it must be cached again together with the summary.